Monday brings a fraud analyst a long backlog of customer reviews and a report due to a regulator by Friday. She wants to see the riskiest cases first and is tired of opening screen after screen to gather background on each one.

Sumsub's listing in the Claude marketplace speaks to this kind of week. It says that users can do four things without clicking through the Sumsub Dashboard: triage their review queue by risk, assemble due-diligence dossiers, investigate suspicious activity, and draft regulatory reports. The integration connects Claude to her Sumsub account and takes requests in plain language. She might ask Claude to sort the queue by risk, request a dossier on the top case, look into the activity that seems suspicious, and ask for a draft of the report. On reports, the listing's claim is about drafting them.